At the start of each term, a coding bootcamp's operations lead spends an afternoon clicking through the Claude Console to bring the school's organization up to date. A teaching assistant offered to record a browser macro that repeats the clicks, but it would break whenever a page layout changed.

Anthropic offers a proper interface for this kind of job. The Admin API, released on November 21, 2024, lets users programmatically manage their organization's resources. Its purpose differs from that of the Messages API: the Messages API sends prompts to Claude, while the Admin API works on the organization itself. The bootcamp can write the start-of-term routine as a script that calls the Admin API, review it like any other code, and run it again each term with no browser automation involved.